Claude Startups, Anthropic's program for early-stage founders, continues for its current members even though the cohort is full. Membership includes offers on AI-native tools through the Claude Startup Stack, a collection of offers from companies building on Claude. It also includes access to group sessions with Anthropic's Applied AI team every other week, along with invites to Claude Startup events, hackathons, and community meetups.